**Q: Somebody changed one of the service accounts we manage through the Anthropic Terraform provider, and I'm curious who. Is that recorded anywhere on the resource?**

Yes, the `anthropic_service_account` resource exposes three read-only String attributes for this. `updated_by_actor_id` identifies the actor that last updated the service account, `created_by_actor_id` identifies the actor that created it, and `archived_by_actor_id` identifies the actor that archived it. Each holds a tagged ID, prefixed with either `user_` or `svac_`.

For your case, `updated_by_actor_id` is the one to check, and it refers to the last update. You can read it alongside `updated_at`, which says when the service account was last updated.